**The `mirror_error` message**

`mirror_error` is the subtype of a system message that the Claude Agent SDK emits when it cannot deliver a batch of transcript data to a `SessionStore`, the adapter that mirrors transcripts to durable storage. The message has this shape:

```text
{ type: "system", subtype: "mirror_error" }
```

When delivery fails, the SDK drops that batch and lets the query continue. Writes to the mirror are best-effort, so a deployment that depends on the durability of the store should raise an alert whenever this message appears.